**Comparison: what Anthropic's Aug 26, 2026 Admin API beta included and excluded**

Anthropic's Admin API, which is used to manage an organization, arrived in the ant CLI (a command-line tool) and in the Ruby, PHP, Java, Go, C#, TypeScript, and Python SDKs on Aug 26, 2026. Anthropic announced it as a beta for API accounts. The release did not bring every administrative endpoint to those tools, and the table shows where each area stood on that date.

| Area | Status on Aug 26, 2026 |
|---|---|
| Organization info | In the ant CLI and SDKs |
| Members and invites | In the ant CLI and SDKs |
| Workspaces | In the ant CLI and SDKs |
| API keys and rate limits | In the ant CLI and SDKs |
| Service accounts | In the ant CLI and SDKs |
| Workload identity federation | In the ant CLI and SDKs |
| Customer-managed encryption keys | In the ant CLI and SDKs |
| Usage and cost reports | curl-only |
| Claude Enterprise user-management endpoints | curl-only |
| Claude Enterprise analytics endpoints | curl-only |

Two rows are easy to confuse. Members and invites were covered by the CLI and SDKs, whereas the Claude Enterprise user-management endpoints were not.

The curl-only status was stated with a time qualifier. Anthropic's wording was that usage and cost reports and the Claude Enterprise endpoints stayed curl-only "for now," which describes the situation at the time of the announcement.